**Q: What can I filter on when the clinical-trial-protocol-skill searches for trials, and are there defaults I should know about?**

The clinical-trial-protocol-skill in Anthropic's anthropics/healthcare repository uses the `search_clinical_trials` tool of the clinical trials MCP server. Its parameters are:

- `condition`: a disease or condition, such as "pancreatic cancer"
- `intervention`: a drug, device or treatment, such as "pembrolizumab" or "CAR-T"
- `sponsor`: a sponsor or collaborator name, such as "Pfizer" or "NIH"
- `location`: a city, state or country
- `status`: "recruiting", "active", "completed" or "all"
- `phase`: "1", "2", "3", "4" or "early_phase1"
- `max_results`: the number of results

Two defaults matter. `status` defaults to "recruiting", and `max_results` defaults to 25, with a maximum of 100.